Two full pages are allowed for an Investment Banking / M&A tear sheet from S&P Global's tear-sheet skill, and a third is not. An oversized draft loses its Ownership Snapshot first and its precedent deals (Comparable Sector Transactions) second, while the company's own deals stay. Third, Business Relationships shrinks to 3 competitors and 2 each of suppliers, partners and customers, described in parentheses only. Fourth, Capital Structure's Net Debt/EBITDA becomes one Financial Summary row; last, Trading Comps drops to 3 peers. Every step is completed before the following one starts. The reference in anthropics/financial-services calls this sequence the cut order.